"The founder's playbook: Building an AI-native startup," published by Anthropic on May 14, 2026, has two intended groups of readers. The first is founders who are deciding how to architect their company around AI from day one. The second is the early operators who are helping those founders get there. Anthropic says its best practices were written for both.